**Q: Each row in the `claude agents` screen has a little sentence next to the session name. Where does that text come from?**

That sentence is the row summary, and a Haiku-class model generates it. Agent view, the Claude Code screen you open with `claude agents` (currently in research preview), lists your background sessions one per row. The summary exists so that you can tell what a session is doing, what it needs, or what it produced without opening its transcript.

The content depends on the session's situation. A working row shows what the session says it's doing, such as "Adding swept-AABB checks to CollisionSystem". A blocked row shows the question the session is asking, such as "double jump or wall climb?".